**Q: I supervise a clinic and students rotate out every term. Am I right that the handoff memos in Anthropic's legal-clinic plugin draw their communications history from the comms log?**

That's right. In the legal-clinic plugin of the claude-for-legal repository, the memos produced by `/semester-handoff` read the `--summary` output of the `/client-comms-log` skill for each case and use it to populate the memo's communications-history section. The `--summary` mode condenses a case's log of client contacts into one paragraph: the most recent contact, the total number of entries, the common medium, any open action items on the student's side, and any unanswered communications. Continuity at handoff is one of the skill's stated purposes, so that the next semester's student doesn't re-ask the client questions already answered.